**My Rust service sometimes has a PDF on disk and sometimes just text it generated in memory. Do I need to write the text to a temp file before I can give it to Claude as a document?**

No temp file is needed. The beta Anthropic Rust SDK builds an `Upload` from either place: `Upload::from_path()` takes a path on disk and is awaited, while `Upload::from_bytes()` takes the contents and a file name. Set the type with `content_type()`, then send it through `client.files().upload()`.

```rust
// A file on disk:
let upload = Upload::from_path("report.pdf")
    .await?
    .content_type("application/pdf");
// Or data in memory:
let upload = Upload::from_bytes("Crabs walk sideways.", "notes.txt").content_type("text/plain");

let file = client.files().upload(upload).await?;
let document = DocumentBlockParam::from_file_id(&file.id);
```

The last line turns the uploaded file's ID into a document block for use in a message.